# Two pattern styles in one Claude Code settings file

A developer's `.claude/settings.local.json` can hold two settings that both take path patterns but resolve them differently.

The first is `claudeMdExcludes`. When Claude Code is started at the repository root, the CLAUDE.md instruction files in subdirectories may load on demand as the session goes on. This setting names files, by path or glob, that should never load. Its purpose is to cut out directories you never work in, for example legacy code, vendored subtrees, or packages that belong to other teams. Matching is done against absolute file paths, which is why a relative-style pattern needs a leading `**/` to match anywhere in the tree.

The second is `permissions.deny`, whose `Read` rules block Claude from opening files. A relative rule like `Read(./**/vendor/**/*)` starts from the session's current working directory. Storing it in the settings file at the repository root does not anchor it to the root. Anyone who launches sessions from subdirectories should use the `//`-absolute form in that file.

```json
{
  "claudeMdExcludes": [
    "**/packages/web/**"
  ],
  "permissions": {
    "deny": [
      "Read(//absolute/path/to/repo/**/vendor/**/*)"
    ]
  }
}
```

Here the exclusion skips all CLAUDE.md and rules files under `packages/web/`, while the root CLAUDE.md and other packages' files load normally. The deny rule points at the same vendored files whichever directory the session starts in.

Settings in this file are personal. When Claude Code saves a setting to `.claude/settings.local.json`, it also adds the file to your global gitignore. If you wrote the file by hand, adding it to your gitignore is your job.